Separate consent for read access and for write access is part of how Claude connects to a user's patent and invention data through one marketplace plugin, Lightbringer. The connection uses the authorisation protocol OAuth, and what it can reach is scoped to the Lightbringer organisation for which the user has authenticated.